**Decision guide: one participant or everyone in Zoom Client View**

Many `ZoomMtg` methods in the Zoom Meeting SDK Web Client View, the full-page embedded Zoom interface, come in a single-user form and a whole-meeting form. This guide, based on the Zoom plugin's Client View skill, sorts them by target.

**Silencing audio.** For one person, call `ZoomMtg.mute({ userId, mute: true })`. For the whole meeting, call `ZoomMtg.muteAll({ muteAll: true })`. If the goal is to stop incoming audio, use `ZoomMtg.stopIncomingAudio({ stop: true })`. Video mirroring has its own method, `ZoomMtg.mirrorVideo({ mirror: true })`.

**Sending chat.** `sendChat` takes a `message` and a `userId`, and the value 0 sends the message to everyone.

```javascript
ZoomMtg.sendChat({
  message: 'Hello!',
  userId: 0  // 0 = everyone
});
```

**Raised hands.** `raiseHand` raises one and `lowerHand` lowers one. `ZoomMtg.lowerAllHands({})` lowers every hand at once.

**Highlighting video.** Choose `operateSpotlight` to spotlight a video and `operatePin` to pin one. Either takes `action: 'add'`, and `action: 'remove'` reverses it. Call `ZoomMtg.allowMultiPin({ allow: true })` to allow multi-pin.

**Host actions on a person.** To promote someone, use `makeHost({ userId })` or `makeCoHost({ userId })`; to remove a co-host, use `withdrawCoHost({ userId })`. To hold a participant, call `putOnHold({ userId, bHold: true })`, and to remove one, call `expel({ userId })`.

**The waiting room.** `ZoomMtg.admitAll({})` is the host control that admits everyone waiting there.